A dashboard built quickly in Claude as a prototype can become a live, interactive app that is governed and shareable, and the user can afterward bring that app back inline with Claude. The product advertising this round trip in the Claude Marketplace is Omni Analytics, and the converted dashboards are Omni apps. Its listing titles the capability "Turn prototype dashboards into governed, shareable apps."